Developers and architects who ask how content is structured in Agility CMS are asking about an instance's content models, component models, page models, fields and containers. Explaining that structure, designing it and changing it all fall to one skill in the Agility CMS plugin listed in the Claude marketplace. The name of that skill is content-modeling.